# Data residency in the `anthropic_beta_workspace` data source

The Anthropic Terraform provider, installed from the source address `anthropics/anthropic`, manages an Anthropic organization and its Claude Managed Agents resources as code. It is in public beta, so breaking changes are possible. Its `anthropic_beta_workspace` data source looks up one Workspace by `workspace_id` and reports that Workspace's settings, among them a read-only block named `data_residency`.

Three attributes make up the block. Two of them concern the inference geo, and one concerns where Workspace data is stored.

`allowed_inference_geos` is a List of String that holds the permitted inference geo values. The API has a special value, "unrestricted", meaning that every geo is allowed. Terraform represents that value as a list with a single element, `["unrestricted"]`, so the attribute is a list even when nothing is restricted.

`default_inference_geo` is a String. When a request leaves out the inference geo parameter, this is the geo that gets applied. It can be "global" or "us".

`workspace_geo` is also a String, but it names the geographic region for workspace data storage instead of an inference geo. Its one available value is "us", and it cannot be changed once the Workspace has been created.

| Attribute | Type | Subject | Values |
|---|---|---|---|
| `allowed_inference_geos` | List of String | Permitted inference geos | `["unrestricted"]` when all geos are allowed |
| `default_inference_geo` | String | Geo for requests that omit the parameter | "global", "us" |
| `workspace_geo` | String | Region for data storage, immutable after creation | "us" |